# Before and after: scheduled tasks and MCP requests in Claude Code

Scheduled tasks and requests from Model Context Protocol (MCP) servers were touched by four entries in Claude Code 2.1.316 (October 31, 2026) and 2.1.317 (November 3, 2026).

| Situation | Version | Before | After |
|---|---|---|---|
| An MCP server asks for a form in a cloud session | 2.1.316 | Canceled without the user seeing it | A form card to fill in or decline |
| An MCP server asks the user to visit a link in a cloud session | 2.1.317 | The request went unseen | A link card to open or decline |
| A new cloud scheduled task gets connectors nobody asked for | 2.1.317 | This warning did not exist | `/schedule` warns and says how to remove them |
| An `autoMode.allow` list lacks `"$defaults"` | 2.1.316 | The built-in rule on scheduled-task prompts was removed | That rule stays in place |

The two cards belong to cloud sessions and shipped one after the other: forms first, links three days later. Either card lets the user say no.

The `/schedule` warning concerns newly created cloud scheduled tasks. It appears when the task receives connectors beyond those requested, and it includes removal instructions.

The last row affects anyone who writes a custom allow list for auto mode. From 2.1.316 onward, leaving `"$defaults"` out of `autoMode.allow` does not take away the built-in rule that covers scheduled-task prompts.